Tired of deciding case by case, data engineer Hana would like any unlisted host refused outright when Claude Code's sandboxed commands try to reach it, with no approval question in between.

The Boolean setting `sandbox.network.strictAllowlist` does that. Set to `true`, it makes Claude Code deny sandboxed commands access to hosts outside the network allowlist instead of prompting:

```json
{
  "sandbox": {
    "network": {
      "strictAllowlist": true
    }
  }
}
```

She can set it in user settings, managed settings, or through `--settings`. In-process tools such as `WebFetch` are not governed by it and still follow their own permission rules.

The default is `false`. In that state Claude Code allows, asks about, or refuses an unlisted host according to the permission mode, unless a setting such as `allowManagedDomainsOnly` refuses the host first.